**Q: In a Zoom cobrowse session, does only the support agent need a token? I figured the customer side wouldn't have to authenticate.**

Both sides need one. In the Zoom Cobrowse SDK, customers and agents alike authenticate with JSON Web Tokens (JWTs), according to the get-started guide in the Zoom plugin for Claude in Anthropic's knowledge-work-plugins repository.

Every one of these JWTs has the same header:

```json
{
  "alg": "HS256",
  "typ": "JWT"
}
```

The payload is the part that differs by role. A customer's token sets `role_type` to `1`, and an agent's token sets `role_type` to `2`. In the guide's examples, the customer payload uses `"user_id": "user1_customer"` and the agent payload uses `"user_id": "user2_agent"`, while both put the SDK Key in `app_key`.